Reward links to partner online stores, the reward rate at each of those stores and a QR code for PC can all be suggested in addition to whatever discounts a shopper has already been shown. The links are Paybooc Shopping Rewards links. They come from the Paybooc plugin for Claude, whose marketplace listing states that no other tool can create them.